**Q: We think our app has been compromised. Can I revoke its App Attest integration temporarily and switch it back on afterward?**

You can revoke it, but you can't undo that. Revoking the app integration, the Claude Console registration for your iOS or macOS app, is how you stop a compromised or retired app from calling the Claude API, and it is permanent. It applies to every bundle ID in the integration, revokes the outstanding tokens, and stops devices from requesting new ones.

Getting access back means creating a new app integration and updating your app to use the new client ID, which it passes to `.appAttest(clientID:)` in the Claude for Foundation Models Swift package (beta, requiring the OS 27 betas).